`output_config={"format": {...}}` is where a raw structured-output schema goes in the `anthropic` Python SDK 1.x. It replaces `output_format={...}` whenever that value was a dict or TypedDict, such as `{"type": "json_schema", ...}`. If the call already passes `output_config`, for example to set `effort`, the `format` key is merged into that existing dict. In the example, `Order` is a Pydantic model.

```python
client.beta.messages.create(
    ...,
    output_config={"format": {"type": "json_schema", "schema": Order.model_json_schema()}},
)
```